Microsoft 365 search in Tribe AI's Brand Voice plugin begins with SharePoint. The discover-brand skill's strategy is to check marketing or communications SharePoint sites first, which it describes as the most common location for brand docs. It then searches the document libraries on those sites for PDF brand guides and PowerPoint brand decks, with queries such as "brand guide", "brand book" and "editorial guidelines". SharePoint metadata is used to find brand-tagged content.